**Finding the right `ant` command for a Claude API call**

A developer who knows what to act on and what to do to it can assemble a Claude API command in the `ant` CLI: name the resource first, then the action, then any flags. Listing models becomes `ant models list`. When one resource is nested under another, colons separate the names, which gives the general form `ant <resource>[:<subresource>] <action> [flags]`. To see which resources exist, run `ant --help`. To see the flags for one subcommand, add `--help` to the end of it:

```bash
ant messages create --help
```